Dropping effort to `high` and moving to adaptive thinking are alternative repairs for one Claude API failure. The first edits `output_config.effort` and leaves thinking off. The second edits the thinking setting, either by removing `thinking` from the request or by sending this field:

```json
"thinking": {"type": "adaptive"}
```

Either edit resolves the 400 `invalid_request_error` that Claude Opus 5, Claude Sonnet 5.5 and Claude Haiku 5.5 return for `xhigh` or `max` without thinking, the one stating that the level "is not supported when thinking is disabled on this model".